A newly promoted office manager has been told that an AI tool on her desktop can take over some of her routine work, but she wants one short read that explains where to begin. A fitting starting point is "Best practices for getting started with Claude Cowork", an article by Austin Lau, growth marketing lead at Anthropic, dated June 3, 2026. It is listed as an 11-minute read. The article covers three things: when to use Claude Cowork, how to decide which workflows to delegate to it, and concrete steps to get started. Lau's examples come from his own marketing work, and he asks readers to look for the pattern in them rather than copy a workflow, so the guidance applies to an office manager's tasks as well.